After a teammate added a git certificate setting to the fleet's pod spec, Darius, a site reliability engineer, went looking for the runner's report of what it did with that setting. Half of his machines run an image built months ago, and he wants to know which ones get the special treatment.

Darius operates a Claude Code self-hosted environment, in public beta on Team and Enterprise plans. Its runners handle `GIT_SSL_CAINFO` and `GIT_SSL_NO_VERIFY` specially under two conditions. First, one of the variables is set in the environment of a runner whose sessions use Anthropic-managed git, where the runner's clone and the session's fetches and pushes go through Anthropic. Second, the runner runs Claude Code v2.1.283 or later.

To get the same handling across the fleet, he checks the Claude Code version in each image and updates any runner below v2.1.283.